**Controlling which MCP servers load in a Claude Desktop SSH remote session**

An administrator who wants to govern which MCP servers load when users work on an SSH host from Claude Desktop uses the settings that already apply to a local Code session, because they behave the same way remotely. Those settings are `managedMcpServers`, `isLocalDevMcpEnabled`, `allowedPluginMcpServers`, and `deniedPluginMcpServers`. When an expected server is absent from a remote session, these four are worth checking.